**Checking an MCP server's skills against SEP-2640**

Skills served by an MCP server can be tested for SEP-2640 conformance, digests and frontmatter from the command line, with a JSON report for each skill landing on stdout. A job reads the outcome from the exit code. An empty result from `skills/list` exits `13`, hitting the limits set by `--skill-catalog-max-skills` and `--skill-catalog-max-bytes` before all skills were checked exits `8`, and a violating skill exits `7`. The MCP Inspector CLI does this when `--verify` is added to a `skills/list` or `skills/get` run.